**Q: I'm in HR, not a lawyer. I heard the hiring-review skill won't clear an offer for me unless I confirm an attorney has looked at it. True?**

True. The hiring-review skill in Anthropic's employment-legal plugin has a consequential-action gate, a stop placed before a "Clear to send" recommendation or a final offer letter for signature. Claude is told to read your role under `## Who's using this` in the plugin's CLAUDE.md. If the role is Non-lawyer, it is told to ask whether you have reviewed the offer with an attorney, and not to produce "Clear to send" without an explicit yes. A marked draft flagged for attorney review is fine. The stated reason is that the letter is a contract, and restrictive covenants, classification and jurisdiction-specific terms are difficult to reset once sent.